**Writing useful error hints for a stream wrapper (Python, Claude Managed Agents beta)**

A team that wraps Managed Agents streams in an internal library can save its users time by turning failures into specific hints. This wrapper handles event deltas, the previews of response text that a connection requests through the `event_deltas[]` query parameter.

```python
ACCEPTED = {"agent.message", "agent.thinking"}

def check_values(event_deltas):
    rejected = [v for v in event_deltas if v not in ACCEPTED]
    if rejected:
        raise ValueError(f"event_deltas does not accept {rejected}")

HINTS = {
    400: "If the error names event_deltas, use only agent.message or agent.thinking.",
    404: "Check the path, the IDs, and the managed-agents-2026-04-01 beta header.",
}
```

`check_values` mirrors the server's rule. Exactly two values are valid, and any other draws a 400, so catching the mistake locally avoids a failed request.

The 404 hint lists three causes because a stream URL can fail for any of them: the path is wrong, an ID inside it is wrong, or the request has no managed-agents beta header at all. The header deserves its place in the message because a 404 seldom suggests it. Session thread endpoints sit behind the beta, and to a request without the header they do not exist.

One mistake produces no error status, so the wrapper has to prevent it by design. Opting in is a property of each connection and is not remembered by the session. A connection opened without the parameter works normally and delivers buffered events such as `agent.message`, yet it never emits `event_start` or `event_delta`. The wrapper therefore passes the value on every stream that it opens:

```python
values = ["agent.message"]
check_values(values)
with client.beta.sessions.events.stream(session.id, event_deltas=values) as stream:
    for event in stream:
        print(event.type)
```